InfiniteWatch MCP is a connector listed in the Claude marketplace. According to its listing, it brings customer interaction data and operational context directly into Claude, drawing on three kinds of interaction: voice calls, text conversations and web sessions. The stated uses are analyzing customer interactions, identifying trends and uncovering operational risks with InfiniteWatch data while working in Claude.